**What related-skills-surfacer loads first**

Before it matches recent tasks against the registry of community skills, the related-skills-surfacer skill in the legal-builder-hub plugin (Anthropic's claude-for-legal repository) tells Claude to load context from two places. The first is the hub's configuration file:

```
~/.claude/plugins/config/claude-for-legal/legal-builder-hub/CLAUDE.md
```

It supplies the user's practice profile and the list of installed skills, so that nothing already installed gets suggested. The second is the registry cache from the registry-browser skill.